# Worked example: reading an MCP discovery exchange

A Model Context Protocol (MCP) client speaking protocol version `2026-07-28` wants to learn what a server supports before issuing other requests. It sends `server/discover`, whose params contain nothing except `_meta`, the metadata object:

```json
{
  "jsonrpc": "2.0",
  "id": 1,
  "method": "server/discover",
  "params": {
    "_meta": {
      "io.modelcontextprotocol/protocolVersion": "2026-07-28",
      "io.modelcontextprotocol/clientInfo": {
        "name": "example-client",
        "version": "1.0.0"
      },
      "io.modelcontextprotocol/clientCapabilities": {
        "elicitation": {}
      }
    }
  }
}
```

The server answers:

```json
{
  "jsonrpc": "2.0",
  "id": 1,
  "result": {
    "resultType": "complete",
    "supportedVersions": ["2026-07-28"],
    "capabilities": {
      "tools": {
        "listChanged": true
      },
      "resources": {}
    },
    "_meta": {
      "io.modelcontextprotocol/serverInfo": {
        "name": "example-server",
        "version": "1.0.0"
      }
    },
    "ttlMs": 3600000,
    "cacheScope": "public"
  }
}
```

**What the client said about itself.** The entry `"elicitation": {}` is a capability declaration. It tells the server that this client can gather additional input from the user when the server requests it.

**What the server said about itself.** The result is marked `"resultType": "complete"`, and `supportedVersions` holds the one version this server accepts. Under `capabilities`, the empty object in `"resources": {}` still counts as a declaration: the server supports the resources primitive and can handle `resources/list` and `resources/read`. The `tools` entry declares support for the tools primitive.

**Who is talking.** The two sides name themselves in mirrored places. `io.modelcontextprotocol/clientInfo` sits in the request's `_meta`, and `io.modelcontextprotocol/serverInfo` sits in the result's `_meta`. Each holds a `name` and a `version`, which serve display, logging and debugging.

**Caching fields.** The result ends with `"ttlMs": 3600000`, a freshness hint in milliseconds, and `"cacheScope": "public"`, which indicates who may reuse the response.